**Q: I heard that nonprofits' feedback changed Anthropic's nonprofit tools during development. Is there anything behind that?**

Yes, according to testimonials on Anthropic's Claude for Nonprofits page. A representative of Best Friends said the organization took part in Anthropic's design partner circle, which let it help shape tools around real nonprofit challenges, and was impressed by how quickly Anthropic turned feedback into practical improvements. A global nonprofit said it tested every skill and gave candid feedback, including that the first version assumed a small US charity. It reported that the next version handled a job posting for a role in Bogotá with Colombia's context in mind, and said that seeing its input reflected so quickly matters to a global organization.